**Q: I'm new to Zoom's web SDK. I've got the embedded client set up on my page, but what do I call to actually get into a meeting, and then to get out of it?**

Two methods on that client handle it. With Component View, the embeddable option in the Zoom Meeting SDK for Web, you join by awaiting `client.join()` and passing `sdkKey`, `signature`, `meetingNumber` and `userName`. The signature comes from an authentication backend, which the SDK requires. Leaving is a single call, `client.leaveMeeting()`. The Zoom plugin's web reference in Anthropic's knowledge-work-plugins repository writes both tasks like this:

```javascript
await client.join({
  sdkKey: SDK_KEY,
  signature: signature,
  meetingNumber: meetingNumber,
  userName: 'User',
});

client.leaveMeeting();
```